An office manager at a landscaping company wants crew leads to be able to talk on site with homeowners who speak other languages. Some leads carry iPhones, some carry Android phones, and one prefers an iPad. Before recommending anything, he needs to know who can use it.

The feature he is looking for is live translation, in which two people share one phone while Claude displays and speaks each translation. It is in beta and offered on the Pro, Max, and Ultra plans. It works in Claude for Android and in Claude for iOS, where it is limited to iPhone. The leads with iPhones or Android phones can use it if they are on one of those three plans. The lead with the iPad would need to switch to an iPhone or an Android phone.